**solstone and Claude: an overview**

solstone is a personal journal platform, and it is open source. Its journal holds people, projects and conversations, and that material is kept on the user's own computer. The solstone connector, listed in the Claude marketplace at claude.com/marketplace/plugins/solstone, links such a journal to Claude so that Claude can work from it.

The listing gives three kinds of work, and each lines up with one kind of thing the journal holds. For people, Claude can look someone up before the user meets them. For projects, Claude can help the user catch up on one. For conversations, Claude can find what was said. In all three cases the information comes from the user's solstone journal.

solstone also describes the controls that come with this access. According to its listing, the user chooses what Claude can see, and the choice is between all of the journal and just parts of it. The listing adds that every request Claude makes shows up in the journal, so a lookup of a person or a search for a remark is visible to the user in the same journal that was consulted. The last control is the connection itself: solstone says the user can disconnect at any time.